An aerospace supplier keeps its Microsoft 365 tenant in GCC High. Its messaging administrator, Ruth, wants to roll out Claude in Outlook and assumes she can approve Anthropic's application as a commercial customer would.

That route is closed to her, because Anthropic's multi-tenant application for Claude for Outlook exists only in the global cloud. A tenant in GCC High, DoD, or 21Vianet must register its own Microsoft Entra application and pass its client ID in the add-in's manifest as `graph_client_id`. A second parameter, `graph_cloud`, names the cloud:

| Tenant | `graph_cloud` |
| - | - |
| Commercial or GCC | `global` (default; may be omitted) |
| GCC High | `us-gov-high` |
| DoD | `us-gov-dod` |
| 21Vianet (China) | `china` |

Ruth's value is `us-gov-high`. GCC High and 21Vianet tenants may omit `graph_cloud`, since the add-in detects those clouds at sign-in. DoD tenants must always set it.